**Choosing a lesson in "AI Capabilities and Limitations" (Claude Academy)**

The Claude Academy course "AI Capabilities and Limitations" has 13 lessons, and its section and lesson titles show where to look for a given subject. The table matches a goal with a place in the course.

| If you are looking for | Go to |
|---|---|
| Next token prediction | "Next Token Prediction", then "Try It Out: Next Token Prediction" |
| Knowledge | "Knowledge", then "Try It Out: Knowledge" |
| Working memory | "Working Memory", then "Try It Out: Working Memory" |
| Steerability | "Steerability", then "Try It Out: Steerability" |
| The closing material | "When Properties Collide" and "Next Steps" |
| The end of the course | The Course Quiz and the completion badge |

The first four rows are the core topic sections of the course. Every one of them has two lessons: one that bears the topic's name and one whose title starts with "Try It Out". Someone returning to a topic can therefore expect both lessons side by side in the same section.

For the Knowledge topic, the second lesson of the pair is "Try It Out: Knowledge". It is lesson 7 of 13 and needs 5 minutes.

A learner who has been through all four topics moves on to the last section, "Putting it all together and next steps", which is where "When Properties Collide" and "Next Steps" are found. The Course Quiz and the completion badge come after the lessons.